**My gateway returns 200 to both of Claude Tag's test requests, yet the check fails. Can I just skip it?**

No, don't skip it. One of the two requests in the connection check for Claude Tag's Federated agent access carries a token whose subject isn't your organization, and the gateway has to reject that one with 401 or 403. A 2xx answer to it means your gateway's subject check is missing or wrong.

A gateway that might accept tokens for a subject outside your organization must be fixed before you connect it. Skipping is meant only for a gateway that can't be reached from the internet yet or can't accept a token for your **Control subject** yet. Correct the subject check, then run the connection check again from the **Connect a gateway** dialog.